Checking whether a screen recognises PD-L1 binders beyond PD-1 itself called for binders in other formats. Gainza et al. (Nature, 2023) supplied two de novo designs, DBL2_02 (PDB 7XAD) and DBL1_03 (PDB 7XYQ). PD-L1 co-crystal structures supplied the variable regions, or Fv, of BMS-936559 (PDB 5GGT), avelumab (5GRJ), durvalumab (5X8M) and atezolizumab (5X8L). Envafolimab's PD-L1-binding domain, the single-domain antibody KN035, came from PDB 5JDS. Together they form the known-binder set of the Binder Gauntlet back-test.